**An analogy for new developers: the Claude context window as a cook's countertop**

Picture a cook with years of training and a countertop of fixed size. For a Claude model, the years of training correspond to the large corpus of data it learned from. The countertop corresponds to the context window: the text the model can reference while it generates a response, which serves as its "working memory". The two are separate things.

The finished dish is plated on the same countertop, because the response itself is part of the context window. On the Claude API, the space is shared by:

- the system prompt
- your tool definitions
- each entry in `messages`, with any tool results, images and documents
- whatever Claude generates during the turn, extended thinking included

In a standard multi-turn API conversation, nobody clears the counter between courses. The window begins at 0 tokens. Turn 1 places a user message and a response on it. Both remain, preserved completely, and form part of the input to turn 2 along with the new user message. Turn 3 receives all of that again, plus another message. Once the accumulated text reaches the window's limit, the limit cuts off the output of the turn in progress.

Clutter is the last part of the analogy. A larger window lets the model take on longer and more complex prompts, yet a fuller window is not automatically a better one. Accuracy and recall degrade as the token count climbs, an effect called *context rot*. Choosing what goes into the request therefore matters as much as the amount of room the model offers.